To have the Claude API hold a response to a rule, rather than having PHP code check it afterward, the rule must be part of the schema that is sent. For structured outputs (Claude replies that follow a JSON schema), the Claude PHP SDK sends five kinds of information from its `#[Constrained]` attribute: a field description, a format, a constant value, the class of an array's elements, and a minimum item count of 0 or 1 only.

```php
#[Constrained(description: 'Team inbox', format: 'email')]
public string $inbox;
```

The matching argument names are `description`, `format`, `const`, `itemClass` and `minItems`.